A missing Notion or Trello connector on one run should not erase where an owner chose to view their content calendar. Anthropic's Small Business plugin covers this case with a fallback: Claude still updates `content-calendar.md`, shows the calendar as an artifact, and explains that the owner's chosen location was skipped and for what reason. The stored choice stays untouched in the file. That choice is the `Home:` line, and the rule against clearing it belongs to the social-content-engine skill.